**RSIDs when redlining with the docx skill: keep the old ones or use new?**

Both, for different text. An RSID is the value in a run's `w:rsidR` attribute, as in this run from the skill's example:

```xml
<w:r w:rsidR="00AB12CD"><w:t>The term is </w:t></w:r>
```

For unchanged text, the docx skill tells Claude to preserve the original run's RSID by extracting the `<w:r>` element from the original Word document and reusing it. For the new tracked changes, the skill's `unpack.py` script suggests an RSID when it unpacks the file, and Claude copies that value for use in its editing scripts. The docx skill is an example in Anthropic's November 2025 article "How to create Skills: Key steps, limitations, and examples".